The UI5 Modernization plugin in the claude.com marketplace upgrades SAPUI5 and OpenUI5 apps through a five-phase workflow in which every phase makes its own separate commit. Its listing gives easy rollback as the reason for committing this way. A final report then documents any issues that require manual attention, so remaining work is written down for the developer.